An anonymous tip about a store director reaches a retailer's employment lawyer on Monday morning. She wants to begin a proper record and to know what information to have ready.

With the employment-legal plugin from Anthropic's claude-for-legal repository, she can run this command:

```
/employment-legal:investigation-open
```

Saying "open an investigation" or "start an investigation into" works too. Each triggers Mode 1 of the plugin's internal-investigation skill, which opens a new matter.

The intake questions arrive in a single block. Claude asks for the allegation or concern in plain terms, the complainant or trigger (complaint, tip, audit, manager observation), the respondent or subject, and the approximate timeframe of the alleged conduct. It asks whether the matter is attorney-directed and what type of investigation it is. It also asks about representation and employer status, which surfaces parallel legal frameworks that change interview procedure.